A climate-research group's data-cleaning agent uses only shell commands. One afternoon its run reports that it is waiting on an action, and the developer hunts for a reply that her code forgot to send.

There is none to send. On a self-hosted Claude Managed Agents server, workers run built-in tools such as `bash`, and such calls don't normally pause a session. When about 3 minutes pass without a worker taking the call, the session pauses: `session.status_idle` arrives with `stop_reason.type` set to `requires_action`. The pause lasts until a worker returns the result.

Her code should leave the event stream open, since the turn continues once a worker runs the call. This Python branch keeps the loop reading:

```python
match event.type:
    case "session.status_idle":
        if event.stop_reason.type != "requires_action":
            break
```

Custom tool calls and confirmation requests differ: only your code can answer those.